A purchaser at a packaging firm starts the day with dozens of open orders to suppliers and no quick way to tell which problem to chase first. Some deliveries are overdue, some suppliers never confirmed, and a few orders may not have gone out at all.

The `m3-buyer` component of the Infor Industry AI for Claude plugin is aimed at this job. Its Claude marketplace listing says that it runs the operational buyer's work in Infor M3, including a morning view of what needs attention today. That view is ranked by the orders that depend on each item, which gives the purchaser a basis for choosing where to begin.

The component also covers purchase orders that are late, unconfirmed, blocked or not yet sent. The listing says the plugin works on live M3 data, puts every change behind an explicit yes, and requires the M3 connector (M3 BE MCP).